Two cloud offerings bill in a unit other than a direct token or runtime charge. One is Claude Models on Google Cloud (Anthropic managed). The other is Claude Platform on AWS, where the token charges and runtime charges of a Claude Managed Agents session are each converted at the standard rate. The unit that usage is billed in on both offerings is the Claude Consumption Unit.